Jobs in a smart-building dashboard crawl. The agent audits energy use across many sites and calls a meter-reading function hosted in the vendor's own app. The app collects those calls in a queue and works through them only when the session goes quiet.

That queue is the cause. In Claude Managed Agents (beta), a workflow run executes many agents in separate session threads. One thread can be waiting on the client for a custom tool's answer while the session stays `running`. The session goes `idle` with `requires_action` only when no thread is working and a thread waits on the client, so a queued call can sit for as long as other threads are busy.

The app should handle each `agent.custom_tool_use` event as it arrives on the event stream. It checks `evaluated_permission`, runs the function only if the call is allowed, and sends back a `user.custom_tool_result`.